Knowing the language of an Anthropic SDK tells a developer how to reach agents in the beta Managed Agents API. From PHP, the expression is `$client->beta->agents`. From Go, it is `client.Beta.Agents`, with capital letters on both parts after the client. Rust and Java share `client.beta().agents()`. The remaining form covers Ruby, Python and TypeScript, which all use `client.beta.agents`.